**Four plausible guesses about the Claude Files API, corrected**

Habits from other libraries suggest each guess below. The corrections are for the Anthropic Python SDK, version 0.124.0 or later, which reaches the Files API through `client.files` without a beta header. Amazon Bedrock and Google Vertex AI do not offer the API.

*Guess: `client.files.list().data` is the complete collection.* That attribute contains the first page and nothing further. Looping over the result itself makes the SDK fetch every page:

```python
for f in client.files.list():
    print(f"{f.id}: {f.filename} ({f.size_bytes} bytes)")
```

Reserve `.data` for cases where one page is enough.

*Guess: `download` saves the file by itself.* Writing to disk is a second step, performed on the returned object. The ID must also belong to a file produced by the code execution tool or skills, because user uploads are not downloadable.

```python
file_content = client.files.download("file_011CNha8iCJcU1wXNR6q4V8w")
file_content.write_to_file("output.txt")
```

*Guess: `file_content.text` is a string attribute.* On a download result, `text` is a method. Call `file_content.text()` to hold the contents in memory as text, or `file_content.read()` to hold them as bytes.

*Guess: images and PDFs need differently shaped file references.* In a Messages API request, the outer `type` of the content block changes and the `source` object keeps one shape, carrying the ID that the upload returned:

```python
png_block = {"type": "image", "source": {"type": "file", "file_id": image_file.id}}
pdf_block = {"type": "document", "source": {"type": "file", "file_id": uploaded.id}}
```

Here `image_file` and `uploaded` are the results of two earlier `client.files.upload` calls, one for a PNG and one for a PDF.